**I'm twenty messages into planning a report and want to fork the thread from message five to try another direction. That should be possible in the merged Claude, shouldn't it?**

That isn't possible there at present. Branching a conversation from an earlier point is not available in the new Claude experience that merges Claude Cowork and chat, and it's among the current limitations. You can still stop or redirect Claude while it works.

The limitation applies to accounts that have the new experience. That covers Pro, Max, and Ultra plans as the staged rollout reaches each account, and Team and Enterprise plans where Chat and Cowork unified is turned on.